**Our service uses the Claude API for a live chat feature and for a nightly job. Can I report one average latency for the whole thing? It would make the dashboard tidier.**

One blended number will mislead you, because it describes two different kinds of traffic as if they were one. Treat the interactive path and the nightly job separately at every step: profile each, rank the candidate changes for each, and report each result on its own. The useful changes can differ too. Streaming, for example, suits the chat feature, where a person watches the reply arrive, and is not worth raising for the job that nobody watches. An application with only one kind of traffic has no need for this split.